**Moving a containerized Claude Agent SDK agent to Fly, E2B, Daytona, Cloudflare or Vercel**

Switching the Claude Cookbook's Python research agent to another provider takes a different deploy command and no rewrite. Vercel Sandbox, Cloudflare Containers, Daytona, E2B and Fly Machines can all run it, and in each case you get a URL with port 8000 exposed. To keep sessions, the saved conversations that the Claude Agent SDK resumes, attach storage at `/data`. The piece that stays identical across all five providers is `hosting/Dockerfile`.